**Two responses to `plugin_not_available`, depending on timing**

The Claude Tag API (beta, Claude Enterprise organizations only) returns `plugin_not_available` with status `400` when an ID added to a Bundle names no plugin that you can add:

```text
plugin_ids: names a Plugin that is not available to the organization
```

What to do depends on when it happens. Right after uploading the plugin, wait for its content scan to finish and retry. In other cases, take every ID from `error.details.plugin_ids` and check it against the conditions for adding plugins.